Batch background removal for a furniture catalog runs for minutes, and the developer is ready to write a special parser for the moment when Claude pauses for it.

None is needed. With async tools on the Claude API, on a model that supports them, Claude calls the wait tool like any tool that the application runs. The `stop_reason` is `tool_use`, and the block looks like this:

```json
{ "type": "tool_use", "id": "toolu_02", "name": "wait", "input": { "timeout_seconds": 120 } }
```

The answer is an ordinary `tool_result` in the next `user` message. It can't be a running result, meaning one with `"status": "running"`. Late results, the outputs of earlier slow calls, go in that same message:

```json
{
  "role": "user",
  "content": [
    { "type": "tool_result", "tool_use_id": "toolu_02", "content": "A result arrived." },
    { "type": "tool_result", "tool_use_id": "toolu_01", "content": "Job 7 finished: 400 images processed." }
  ]
}
```